Diego, a data analyst, gets asked questions that a standard dashboard cannot answer: which tools fail most often, how long automated checks keep developers waiting, and what each person spends per model. He prefers to work in SQL.

The Claude Code OTel quickstart sets up custom telemetry for this. It configures Claude Code to export OpenTelemetry straight to the Google Cloud Observability suite, including Cloud Logging and Cloud Monitoring. It also routes logs into partitioned BigQuery tables, one for each event type: API requests, tool decisions, tool results, assistant responses, and completed hook executions. The quickstart ships SQL queries for spend per developer/model, tool success and latency, hook wait time, and per-turn and per-session analytics. Diego can begin from those queries rather than writing them from nothing.